Every `thinking` block that a museum ticketing agent receives from `claude-fable-5-1` has a signature and an empty string. The developer hoped to display what the agent was doing before each booking call, and has tried rewording the prompt without result.

```json
{
  "type": "thinking",
  "thinking": "",
  "signature": "Es8CCkYICxIM..."
}
```

The cause is a default. Claude Fable 5.1 writes progress updates, its short notes between tool calls, as `thinking` blocks. On all models that do so, thinking `display` defaults to `"omitted"`, and that value leaves update blocks empty.

Getting the text takes another setting. `display: "updates"` with the `thinking-display-updates-2026-08-18` beta returns it, and any block with text is then an update. `display: "summarized"` also returns it, but nothing tells updates from reasoning. A block can still be empty under any value.